Priya runs IT for a mid-sized accounting firm. She wants staff to use Claude inside Excel and Word, with the model calls going through the firm's own cloud account instead of Anthropic's API. For that she needs an add-in manifest that already carries the firm's settings.

The claude-for-msft-365-install plugin, in Anthropic's anthropics/financial-services repository, has a command for this: `/claude-for-msft-365-install:manifest`. It generates the Claude Office add-in manifest XML with the organization's cloud config baked in. The work is done by `scripts/build-manifest.mjs`, which fetches the canonical manifest and appends the config to the taskpane URL. Priya installs the plugin first:

```bash
claude plugin marketplace add anthropics/financial-services
claude plugin install claude-for-msft-365-install@claude-for-financial-services
```

She then runs `/claude-for-msft-365-install:manifest` inside the session and supplies the keys for her cloud.